Members of a beekeeping association post questions on a PHP forum, and the webmaster would like a draft reply from Claude under each new one. He has the Anthropic PHP SDK installed and needs to know what the call looks like.

A message goes to Claude through `$client->messages->create()` with three named arguments. `model:` holds the model ID, `maxTokens:` takes a number such as `16000`, and `messages:` is an array of associative arrays, each with a `role` and a `content` key.

```php
use Anthropic\Client;

$client = new Client();

$message = $client->messages->create(
    model: 'claude-opus-5-6',
    maxTokens: 16000,
    messages: [
        ['role' => 'user', 'content' => 'When should I add a second super to my hive?'],
    ],
);

foreach ($message->content as $block) {
    if ($block->type === 'text') {
        echo $block->text;
    }
}
```

The reply arrives as an array of blocks in `$message->content`, so the loop checks each block's type before it reads `->text`.